The `version` field of a dependency object in a Claude Code plugin manifest takes a semantic-version range in node-semver syntax. Examples are `~2.1.0`, `^2.0`, `>=1.4` and `=2.1.0`. For a git-backed dependency, check that its maintainer tags releases, since the constraint resolves against git tags on the repository that hosts the plugin and needs those tags in order to resolve.

```json
{ "name": "secrets-vault", "version": ">=1.4" }
```